Marta is community manager for an open-source accounting tool. She would like automated reviews of a newcomer's first change to know who wrote it.

The "Review PRs from External Contributors" example in the Claude Code Action solutions guide (`docs/solutions.md` in `anthropics/claude-code-action`) handles this in its `prompt`, the instructions handed to Claude. The prompt opens with three context lines: the repository, the pull request number and the contributor's username.

```yaml
prompt: |
  REPO: ${{ github.repository }}
  PR NUMBER: ${{ github.event.pull_request.number }}
  CONTRIBUTOR: ${{ github.event.pull_request.user.login }}

  This is a first-time contribution from @${{ github.event.pull_request.user.login }}.
```

Because `CONTRIBUTOR` is filled from the pull request author's login, the username is part of what Claude sees. Marta should note the guide's warning: as written, the workflow doesn't run Claude on pull requests from forks, where first-time contributors' pull requests come from.